**I figured the funnel framework in the Marketing plugin stops once someone converts. Does it?**

It goes one stage further. The performance-report skill in Anthropic's Marketing plugin lists five funnel stages, and Retention comes last, after Awareness, Interest, Consideration and Conversion. Two problem signals mark trouble at Retention: high churn, meaning customers are leaving, and low repeat engagement. The skill names four optimization levers for that stage: onboarding, email nurture, product experience and support. A report showing healthy conversions alongside high churn would therefore point to those four levers.